Does upgrading a Sonnet workload change the share of the input price paid for cached reads? Going from Claude Sonnet 5.5 to Claude Sonnet 5.6 it stays at 5% of base input, which is also the share on Claude Opus 5.5 and Claude Opus 5.6. Other moves can change it. The share drops to 2.5% on Claude Mythos 5.1, Claude Mythos 5.2, Claude Fable 5.1 and Claude Fable 5.2, and it is 10% on the remaining models. These percentages are the prompt caching read rates.